The summary indexed documents approach, an advanced form of retrieval-augmented generation (RAG) for searching a document collection, uses Claude in two steps:

1. **Summarize.** Have Claude generate a concise summary for each document in your corpus.
2. **Rank.** Have Claude rank how relevant each summary is to the query being asked.

Claude does the work at both stages, and the order is fixed because the second step operates on the output of the first. What gets ranked against the query is the set of summaries rather than the full documents.